**Do all writes through the EFS review role require If-None-Match?**

*I noticed the Enterprise Frontier Safeguards review policy has two PutObject statements. Are the conditions the same?*

They share the encryption rule and differ on `If-None-Match`. In the CloudFormation template for an Enterprise Frontier Safeguards (EFS) customer-held Amazon S3 bucket, any write through the review role must use SSE-KMS (server-side encryption with a KMS key, `s3:x-amz-server-side-encryption: aws:kms`) and name the stack's KMS key.

The statement `ReviewCreatesSummariesAndNotices`, covering `review-summaries/` and `review-notices/`, adds a requirement for the `If-None-Match` header, which makes S3 refuse a write onto a name that is taken:

```yaml
"Null":
  s3:if-none-match: "false"
```

`ReviewWritesCasesNamingTheKey`, which covers `review-cases/`, carries no `If-None-Match` condition.